`gcroot`, Finalizer and `LockBits` are the C++/CLI patterns that the Zoom plugin's video-sdk/windows skill names for WinForms apps built on the Zoom Video SDK for Windows. For production quality in those apps, the skill points to `IDisposable` and thread safety. WPF apps have their own pair of names: `Freeze()` and Dispatcher, which the skill lists for converting a Bitmap into a BitmapSource.